A software house is selling its orchestra-scheduling assistant to a new owner, along with saved planning conversations. The tool also corrects musician names inside old turns before resending them, which never caused trouble on Claude Fable 5.1. The buyer plans to run Claude Fable 5.2.

Two rules affect the handover. First, Claude Fable 5.2 enforces the history-editing check for every account, as does Claude Mythos 5.2. This is a breaking change from Claude Fable 5.1, where edited history might or might not get a 400. The corrections belong in a new message, with earlier turns left untouched.

Second, thinking blocks from Claude Fable 5.2 work only in the account that produced them or one linked to it. Any conversation the seller generates on `claude-fable-5-2` will not have working thinking blocks in the buyer's unlinked account.